An engineering team runs an agent that turns bug reports into pull requests, each checked against written criteria. Their orchestration service needs one signal that gives the verdict for each round and what follows.

That signal is `span.outcome_evaluation_end` in Claude Managed Agents (beta). An outcome is a task with a rubric, scored by a separate grader, and this event means the grader finished one iteration. Its payload includes:

- `outcome_evaluation_start_id` and `outcome_id`
- `iteration`
- `result` and `explanation`
- `usage`

The `result` field drives what happens next and takes one of five values: `satisfied`, `needs_revision`, `max_iterations_reached`, `failed`, or `interrupted`. The service should read these events from the session event stream, branch on `result` with a case for all five values, and log `explanation` beside each pull request.